An agricultural co-op's developer has put a date-range cap on every Claude report in her tool, after one of them failed with a `400` error. Now users complain that simple lookups for a single farm program are capped too.

The cap is wider than it needs to be. The Usage and Cost Analytics API's limits on grouping by project or project tag apply to a request that groups by project, by project tag, or by both. The failed report used `group_by[]=claude_project_id`, so it had to obey them, and breaking one returns a `400` error.

A request that only filters, for example with `claude_project_ids[]=claude_proj_...` or `tags[claude_project][program][]=Dairy`, isn't subject to these limits. A tag filter's key and value can appear in request logs, though. Reports that include chat and session tags have separate limits on grouping by `tags.claude_apps`. The feature is in beta under the header `analytics-usage-cost-2026-08-24`.